"Every other change once" names the treatment, in a measured latency search on a Claude API workload, of the planned levers left after caching and the joint sweep of model, effort and thinking. Each gets a single measurement, taken in the order of the workload's profile and by the cheapest route able to see the change. The point of comparison is always the baseline, which is the current setup, and never the pile of changes kept so far. That keeps the testing order from deciding the verdicts.